The Zoom plugin's macOS Lifecycle Workflow for the Zoom Video SDK places setup ahead of joining. Step 2 of its operational sequence is "Initialize SDK and delegate/event bridge," which the page's flowchart splits into two stages, initializing the SDK and attaching delegates. Step 3 follows: "Join session with user identity." The Zoom plugin is a partner-built Claude plugin in Anthropic's knowledge-work-plugins repository on GitHub.